**The button for granting reporting access is missing**

Priya works in people systems at a retailer on Claude Enterprise. Her custom role has the **Analytics** permission, and she has been asked to let regional managers run usage reports for their own teams. A colleague told her which button to click, but it isn't on her screen.

The missing button is **Manage access**, on the **Analytics > Smart reports** page. It controls who can run smart reports, the reports that show how an organization uses Claude. It is visible only to an Owner, a Primary Owner, or someone in a custom role with both the **Analytics** permission and the **Identity & Access** permission.

Priya's role holds only one of the two. Either her custom role needs **Identity & Access** as well, or an Owner or Primary Owner has to add the regional managers instead.